Sealed Safety Data is the data that a Claude Platform workspace using Enterprise Frontier Safeguards (EFS) has written to storage owned by the customer. EFS is in beta and is a form of zero data retention (ZDR). If the workspace also has a customer-managed encryption key (CMEK) attached, Anthropic encrypts the Sealed Safety Data under that key before it writes the data to the customer's bucket.